Two questions are holding up a tea importer who is about to sell to customers across a border: what import charges a parcel will carry, and which delivery choices relate to her shop's payment page.

Tools for both topics appear in the Claude marketplace listing for the Sendcloud plugin. One tool creates a duties and taxes calculation:

```
duties-and-taxes_Create_a_duties_and_taxes_calculation
```

Two more belong to the dynamic checkout group and deal with delivery options, one named as a get operation and one as a post operation:

```
dynamic-checkout_checkout_api_get_delivery_options
dynamic-checkout_checkout_api_post_delivery_options
```

The listing counts checkout among the parts of the delivery journey a merchant can manage just by asking. She first connects her Sendcloud account to Claude, and access follows her existing Sendcloud permissions.